**My understanding was that rebranding a live Sign in with Claude app always means a review and a risk of lockout. Is that true for every organization?**

Two cases differ. If Anthropic invoices your organization, changes to the app need no review at all. If the app is limited to members of your Claude Console organization, those members can keep signing in while a change is being reviewed.

For an ordinary live app, a new name, logo, or homepage saves at once and sends the app back to review. People can usually still sign in during that time, but a new homepage hostname limits sign-in to test users until Anthropic approves it. These rules belong to the Sign in with Claude beta and can change.